**Do we have to buy it again?**

A birdwatching app already uses Claude to write species summaries from one Google Cloud project. The team is spinning up a separate project for a new field-guide website, and the product manager has started drafting another purchase request.

She can discard it. Setup of Claude Models on Google Cloud (Anthropic managed) has four steps, and an additional project starts at the second, so the Marketplace subscription isn't repeated. In the new project, the team does the following:

1. Enables `claude.googleapis.com` and `anthropic-managed-claude.cloudpartnerservices.goog`.
2. Sets up the Anthropic organization: click **Activate** on the Claude page in the Google Cloud console, give a contact email address, follow the setup link, fill in the organization details and accept the terms.
3. Clicks **Open Claude Console** when it appears, and copies the workspace ID for the developers.

IAM roles such as `roles/claude.user` are granted on the project.